**My CI wrapper runs `claude -p --output-format stream-json`, but I can't add flags to the command. Is there any other way to see what subagents are saying?**

Yes. Set the environment variable `CLAUDE_CODE_FORWARD_SUBAGENT_TEXT` to `1`, and Claude Code v2.1.211 or later will put subagent text and thinking blocks into the stream-json output, exactly as the `--forward-subagent-text` flag would. The variable exists for harnesses like yours that launch `claude` without being able to pass the flag.

```bash
export CLAUDE_CODE_FORWARD_SUBAGENT_TEXT=1
```

There is one difference in behavior. If you use the flag anywhere other than non-interactive mode with stream-json output, Claude Code exits with an error. The variable is simply ignored in those other modes, which means you can set it process-wide and nested `claude` invocations still run.